**An admin page cannot display what the vault holds**

A developer building an internal dashboard for Claude Managed Agents might want a "show secret" button beside each vault credential. The API cannot feed such a button, because its responses never contain the secret values that were stored. That rule is the write-only property, and it applies to `token`, `access_token`, `refresh_token`, `client_secret` and `secret_value`.